Rutendo administers Claude Enterprise for a logistics company. Every quarter she asks team leads to tell her which shared collections of Plugins exist, then types the answers into a spreadsheet that is stale within a week.

The List Plugin Marketplaces endpoint of the Claude Plugins API replaces that survey. A plugin marketplace is the place where Plugins live, and one request lists the organization's own marketplaces and its members' personal ones, newest first:

```
GET https://api.anthropic.com/v1/organizations/plugin_marketplaces
```

Her organization qualifies because the Plugins API is available to Claude Enterprise organizations only. Claude Platform (Claude Console) organizations cannot use it, and neither can organizations with HIPAA readiness enabled. The endpoint only reads: marketplaces are created, connected to a repository and deleted in claude.ai, not through this API.